**Token counting, citations and search results**

Token counting, at `/v1/messages/count_tokens`, reports a token count before a request is sent. It is fully eligible for HIPAA readiness and for both kinds of zero data retention on the Claude API: Legacy ZDR and Enterprise Frontier Safeguards ZDR (EFS ZDR, in beta). Citations on `/v1/messages` and search results (`/v1/messages` with a `search_results` source) have the same ratings. The EFS ZDR rating applies to `api.anthropic.com` only.